**Dashboard specification: prompt cache health for Claude agent loops**

This dashboard shows whether prompt caching on the Claude API is doing its job for each agent we operate.

**Panel 1: share of input read from cache.** Draw three reference lines. The line at 80% is a warning, since below roughly that level something may be breaking the cache. The line at 84% is the median Anthropic observed for agent loops over a full day of real traffic. The line at 94% is the floor for the top 10% of loops, coding or otherwise.

**Panel 2: full-price input late in a task.** A well-built loop deep into its work pays full price on less than 1% of input.

**Panel 3: input cost by billing category.** Caching leaves the resending in place and changes the rate. The repeated prefix is billed at the cache-read rate, a tenth of the input price or less, and is processed faster. The 1.25x cache-write rate covers what each turn adds. Configure the read rate per model, because it differs between models.

**Panel 4: gaps between requests.** Plot a histogram with a marker at 5 minutes, the cache's default lifetime. Autonomous loops, with turns seconds apart, should fall well to the left of it. For agents where a person waits between turns, these gap counts are the input for choosing a cache duration.

**Panel 5: turns per task.** Read savings against this panel, because short loops re-read less and save less. In Anthropic's internal, directional pricing at default effort, uncached token cost was 1.7x the cached cost for Claude Haiku 5.5 on short Claude Managed Agents sessions and 7.3x for a Claude Sonnet 5.5 agent that triages bug reports.